`BetaManagedAgentsFileResourceParams::with()` takes two named arguments in the Claude PHP SDK: `fileID`, the ID of an uploaded file, and `mountPath`, the path where it is mounted in a new Claude Managed Agents session. The class lives in the `Anthropic\Beta\Sessions` namespace, and the object it builds goes into the `resources` array at session creation. This form needs PHP SDK 1.0.0 or later; earlier versions require a `type:` argument on most `::with()` calls.

```php
use Anthropic\Beta\Sessions\BetaManagedAgentsFileResourceParams;

$session = $client->beta->sessions->create(
    agent: $agent->id,
    environmentID: $environment->id,
    asyncTools: ['type' => 'enabled'],
    resources: [
        BetaManagedAgentsFileResourceParams::with(
            fileID: $file->id,
            mountPath: '/data.csv',
        ),
    ],
);
```